Copying a client name from one language into another can break code for Claude Platform on AWS, because the letter case is not uniform. Carrying the C# spelling into Ruby as `AwsClient` raises a `NameError`; Ruby expects `Anthropic::AWSClient`. The mixed-case form is correct in C# (`AnthropicAwsClient`) and TypeScript (`AnthropicAws`), and the Python class takes capitals as `AnthropicAWS`.